Two colleagues share a lunch table and a problem: too much raw data. The engineer has logs from several servers and suspects wasted capacity, while the finance analyst has monthly figures that leadership struggles to read. When Anthropic introduced the analysis tool in October 2024, letting Claude write and run JavaScript in Claude.ai, its examples included both jobs. Engineers could upload performance logs from various servers, and Claude would identify areas for better resource utilization. Finance teams could upload monthly financial data, and Claude would create a financial dashboard to convey key trends and inform decision making. In both of Anthropic's examples, the user began by uploading the data. As of November 5, 2025, Anthropic said code execution was replacing the tool.